`signature_delta` comes just before `content_block_stop` in a thinking block when a Claude Messages API response with thinking is streamed. It carries the signature that the API uses to verify the block's integrity:

```sse
event: content_block_delta
data: {"type": "content_block_delta", "index": 0, "delta": {"type": "signature_delta", "signature": "EqQBCgIYAhIM1gbcDa9GJwZA2b3hGgxBdjrkzLoky3dl1pkiMOYds..."}}
```

The block's text travels separately, in `thinking_delta` events that fill its `thinking` field.